**Streaming: a block closed with `incomplete: true`. Keep it or toss it?**

Toss it. In a streamed Claude API request that uses server-side fallback with Resumable Messages (beta, header `resumption-2026-10-08`), leave out any block that closes with `incomplete: true`. That is the unfinished block of the model that refused, and it isn't part of `content`, so remove it from your display as well. The `fallback` block then takes that block's `index`. Say the block at index 2 closes as incomplete: the `fallback` block arrives at index 2. If you accumulate blocks by `index`, clear that slot so the discarded content doesn't merge with the `fallback` block. Complete blocks from the refusing model stay.